**Q: How do I get Prometheus metrics out of a self-hosted Claude Managed Agents server, and what auth does the scraper need?**

The Prometheus metrics endpoint is off by default. Turn it on with an OpenTelemetry environment variable:

```
OTEL_METRICS_EXPORTER=prometheus
```

If you set no address, the endpoint listens on `localhost:9464`, which only the same machine can reach.

Your scraper needs no credential, because the endpoint asks for none. Who can read the metrics therefore depends on where the endpoint listens. The method of enabling it matters here: turned on through the server Helm chart, it listens on port 9464 of every server pod instead.